A developer with a .md or .csv file already has plain text, even though the extension is not .txt. Besides including its content directly in a message, the developer can upload such a file and use it as a document with the Claude API. The condition for this route is to declare the content type explicitly during the upload, and the value to declare is `text/plain`.